**Q: Before I commit an evening to it, what will I get from "The 4D Framework" lesson in the creative AI fluency course, and how long is the video?**

The video runs 12 minutes. It examines each of the four AI Fluency competencies (Delegation, Description, Discernment, and Diligence) and demonstrates how they form the Two Nested Loops, an inner and an outer pairing of those competencies. The lesson, part of Claude Academy's AI Fluency for Creative Work course, has three goals. By the end you should be able to describe the four competencies, recognize the Two Nested Loops and how both work in action, and understand how the course uses them: the inner loop to articulate your practice, the outer loop to decide AI's role in it.